`/create-docker-mcp-tunnel [deployment-dir]` is a command in the mcp-tunnels plugin, published in the anthropics/claude-plugins-official GitHub repository. It drives the MCP tunnels quickstart end to end, from zero to the point where Claude calls a private MCP server through a tunnel that Anthropic operates. The setup uses Docker Compose with manually supplied credentials, which the command describes as the shortest path for local testing. The optional argument names the deployment directory; without it, files go into `./mcp-tunnel`.